A 400 error on a Messages API request that declares the `wait` tool can come from the choice of model. The same error appears when the request holds a `tool_result` marked `"running"`, or a later result for a call that already had its first answer. All three elements belong to async tools, a feature that starts with Claude Opus 4.8. Models released before that one lack support, so they reject a request containing even one of the three.